A human resources lead at a publishing company is asked at a staff meeting what people actually end up doing once AI agents arrive. She wants an honest answer backed by data.

The 2026 State of AI Agents Report asked respondents which tasks their employees spend more time on since deploying AI agents. Learning new skills led, named by 70%. Strategic or creative work followed at 66%, and relationship building with clients or colleagues at 60%. A fourth figure belongs in her answer too: 56% also reported that employees spend more time on routine or repetitive tasks. The report summarizes the result as a shift toward strategic work, relationships and skill development rather than routine execution. Each percentage is the share of respondents who chose that answer, not a share of working hours.